**Three handoffs compared: HubSpot queue, CSV file and email copy**

Content produced with the social-content-engine skill in Anthropic's Small Business plugin (in the anthropics/knowledge-work-plugins repository on GitHub) reaches the owner in one of three forms. In none of them does Claude publish anything. Social posts are staged so that the owner controls go-live and can cancel or edit them, and email is not even staged.

With **HubSpot staging**, the handoff is a verified queue. After the last post is scheduled, Claude runs this query:

```
GET /marketing/v3/social/posts?status=SCHEDULED&campaignId=<campaign_id>
```

The results appear as a table of date, channel, the caption's first 60 characters and status, alongside the campaign link `https://app.hubspot.com/content/{portalId}/social/campaigns/{campaign_id}`. Claude tells the owner: "Posts are scheduled and will publish automatically. You can cancel or edit any post in HubSpot before the send time."

With the **CSV fallback**, used when HubSpot staging is not available, the handoff is a file that the owner imports into Buffer, Later or another scheduler. The skill shows the headers and an example row:

```
Date,Time,Channel,Caption,ImageURL,Status
2026-06-03,10:00 AM CDT,Instagram,"Summer Sale: 30% off candles ☀️ ...",https://canva.com/export/...,Scheduled
```

With **email**, the handoff is text in the conversation. Claude presents the approved subject, preheader and body inline, arranged by send date, for the owner to paste into their own sending tool:

```
Jul 11 — "Your service plan renews Aug 1"
Aug 5  — "Two tune-up slots left this month"
```

The skill treats that as the entire email handoff. Offering to send the message and building a Canva design for it are both ruled out.